`organization_role` on a service account has to be `admin` before a Workload Identity Federation profile can manage Claude API organization resources through the Anthropic Terraform provider. The default value, `developer`, falls short. The federation rule that targets the account must also grant the `org:admin` scope, and that rule is created in the Claude Console. Even with both in place, the profile works within the permissions and constraints that apply to federation.